A QA tester at a furniture retailer ran her Claude test set once, saw a passing score, and is ready to sign off. One run is not enough. A model can answer the same eval case differently from one run to the next, so Claude Academy's Introduction to Evals course says to run every setup two or more times before trusting a score. The course's August 2026 demo gave a reason for care. Claude Haiku 4.5 failed three typical reports on `schedule_status` with the old prompt and passed them on the rerun with the new prompt, though no change had touched that field's line. Results will differ on newer models. The tester should repeat each pairing of prompt and model on the same cases at least twice and compare the scores.